Advolve selected Claude after evaluating multiple AI models for its digital advertising platform. Co-founder João Sobreira set out the requirements and the result in Anthropic's case study: “We needed robust validation mechanisms, reliable code generation support, and the ability to generate effective creative texts for copywriting. Claude consistently outperformed alternatives in our LLM evaluator testing.” The comparison was Advolve's own testing, and the case study does not name the Claude model version involved.